**Q: Would attaching a few sample calls to the web search tool's definition work in the Claude API? I'd like to do the same for bash.**

Bash yes, web search no. The property for this is `input_examples`, which provides example input objects that show Claude how to call a tool.

It is available on user-defined tools and on Anthropic-schema client tools, meaning tools whose schema Anthropic defines but your application executes, such as `bash_20250124`. Server tools, which run on Anthropic's infrastructure, don't support it, and web search is one of them.

Three client-side tools are also excluded. `computer_toolset_20260801` and `browser_toolset_20260801` reject `input_examples` with an `invalid_request_error`, and the wait tool (`wait_20261101`) returns a 400 error for it.